Hana builds a restaurant ordering kiosk and wants Claude's answer to arrive piece by piece while still ending up as a typed `Order` object. Her attempt on the `0.x` Anthropic Python SDK crashed, so she left the line commented out. She returns to it while migrating to v1.

Her line called `messages.parse(stream=True)`. The `parse()` method always performs a non-streaming request, and its `stream` argument never worked. Version 1 removed the argument from `messages.parse()` and `beta.messages.parse()`. The replacement is the streaming helper `messages.stream(...)`, which supports the same structured output types:

```python
# Before (crashed)
client.messages.parse(..., output_format=Order, stream=True)

# After (v1)
with client.messages.stream(..., output_format=Order) as stream:
    for event in stream:
        ...
    order = stream.get_final_message().parsed_output
```

The loop gives her events for the kiosk screen, and `parsed_output` on the final message gives her the order.